**Q: Quick one: a chat ran entirely on Claude Opus 5, and I edited an old message. Does it break once I continue it on Claude Opus 5.6?**

That edit alone won't fail the prefix check, the test that the `system` prompt, `tools`, and messages before a returned thinking block are unchanged. Claude Opus 5 doesn't run the check, and neither do Claude Opus 4.8, 4.7, 4.6, 4.5, 4.1, or Claude Sonnet 5. For a conversation moved from one of them, an edit can fail only if the conversation already holds blocks from a model with preserved thinking, such as Claude Opus 5.6. Once Claude Opus 5.6 has added thinking blocks, that condition is met, so later edits can fail, and by default a failing request returns a 400 error.